A copy of the customer's question, intelligence insights and learnings from past sessions, all paired with Pendo data, are the inputs that Pendo hands over at the start of each customer workflow before results come back. "We don't route through our own infrastructure for the intelligence anymore. We go directly to Claude," said Zain Lakhani, Pendo's Chief AI Officer. By his description, the recipient of those inputs is a cloud session of Claude Managed Agents, which Pendo spins up for every workflow.